Copying a database address straight out of a config file is a habit that a radio station's playlist developer needs to break. She is testing a backup of self-hosted Claude Managed Agents on Kubernetes, and the address that she copied still points at the live database.

The connection string that goes to `pg_restore` needs three edits compared with the one in the server values file (`migrate.database.url`, or `database.url` if that isn't set):

- Change the database name to `<database>_restored`, the second database created for the test.
- Leave out any password, because the command prompts for it.
- Point any certificate path at a copy of the certificate on the machine where she runs the command.

The edited string goes after `-d`:

```bash
age -d -i cma-backup.agekey cma_server-<old-version>.dump.age \
  | PGSSLMODE=require pg_restore -d '<connection-string-for-restored-database>' --no-owner --exit-on-error
```